Website Redesign & Landing Page Design, a plugin in the Claude marketplace, normally returns its redesign as a finished HTML page. When the site being redesigned is a Shopify shop, its listing states that the user also gets a section file, so a Shopify owner receives two outputs: the HTML page and the section file.